**Q: After Claude Cowork goes through the earnings print and my model, what do I get back? Just a recap of the quarter?**

The result is a brief you can act on, with three parts: what moved the stock, where your forecast was off, and the exact cells to look at when you open the workbook.

In an example for a company called ACME, the brief lists adjusted EPS of $2.05 beating the $1.90 Street estimate and names gross margin as the driver, at 45.7% against the model's implied 42.4%. It then flags one assumption to review, `Assumptions!C7`, the FY28E gross margin at 43.0%, because management didn't guide FY28 on the call. Those cell references are your starting point in Claude for Excel.